A team that already has a commerce agent, assistant or chatbot may want it reviewed, or may want its latency, cost, UI or safety brought in line with the reference implementation in `anthropics/commerce-agents`, without beginning a new project. The work involves mapping the shopping or merchant agent (whether running or still being built), setting it against the reference one row at a time, and converting only the rows the team selects. In the commerce-builder plugin for Claude Code, which lives in that GitHub repository, the command for this job is `/review-commerce-agent`.